Every quarter, a finance lead at a software company struggles to predict what her firm will spend on AI models, and engineers pick models without seeing the bill. EvenUp, the personal injury legal AI company, handled this kind of problem by building a tool for it. According to Anthropic's case study, the team of Emre Yamangil, Principal Machine Learning Engineer at EvenUp, used Claude to build an AI cost-and-forecasting system, and that system came to steer the company's decisions about which models to use. The case study also says EvenUp tracks the cost of every task, so a spike in spending can be traced to its origin within a day. Yamangil put the principle in one line: "Cost is something you engineer."